A country director sends data to headquarters and waits for the analysis to come back, though her own staff understand the local situation best. She wants an argument for putting AI tools in their hands.

Nayid Orozco of Prosper Global, a global humanitarian organization, made that argument in Anthropic's "Claude for Nonprofits" Q&A and called the shift "immense." Orozco, who manages the Claude deployment, said country teams hold the deepest knowledge of the contexts they work in. Giving them Claude lets them build on that knowledge and do their own analysis instead of waiting on the center.

Orozco said this produces a more organic approach to adaptive management, one that moves away from traditional top-down models toward locally led action. In Orozco's ranking, that change matters more than any single efficiency gain from expanding Claude to the field.